**When to use `ClaudeSDKClient` in the Claude Agent SDK**

`ClaudeSDKClient` is the stateful way to run an agent in the Python Claude Agent SDK. Opened with `async with`, it maintains conversation state across multiple queries, so each `receive_response()` call builds on previous context. Choose it over the stateless `query()` for multi-turn investigations that build on previous findings, for iterative refinement of research, and for complex analysis that requires sustained context.